**Who drives the conversation while a part is printing?**

At a 3D-printing service, a quoting assistant has always let the Claude SDK's tool runner handle the back-and-forth of tool calls. The developer now wants Claude to start a long print simulation and keep answering the customer's questions about materials until the simulation finishes.

Async tools on the Claude Messages API fit this goal, because a call can stay running and its result can arrive later in the conversation. The SDK tool runner, however, isn't available with async tools.

The developer replaces the runner with an async tool loop that calls the Messages API directly. That loop declares the wait tool (which Claude calls to wait on a running call) on the first request, tracks which calls are still running, and places each late result, the one delivered after the conversation has moved on, at the end of `messages`.